**One tool from setup to maintenance**

Software work begins before any code is written and continues after release. A project moves through Discover, Design, Build and Deploy, and then into Support and Scale. A developer who wants assistance at all of those stages, not only while producing code, can use Claude Code. Anthropic's tool is meant to act as a partner for the whole lifecycle, covering initial setup, deployment and ongoing maintenance as well as implementation.